When an evaluation contains hundreds or thousands of tasks, reading each one inline is not workable for an auditor. A three-tier method handles the scale: scripted checks that cover every task, then careful reading of a stratified sample, then an LLM auditor applied one task at a time. These are Tiers 1, 2 and 3 of the task-design audit that `references/audit.md` gives Claude in the eval-audit-and-sweep skill, found in the `anthropics/cwc-workshops` repository.